A museum's audio-tour script generator reaches Claude through AWS, and its developer is choosing a bucket for Enterprise Frontier Safeguards (EFS, in beta). She reads that "Claude Platform" supports Amazon S3 or Google Cloud Storage and takes the phrase as an umbrella for every way of using Claude, so she drafts a plan around Google Cloud Storage.

In EFS terminology the phrase is narrower. Claude Platform means the Claude API, set up in the Claude Console. Claude Platform on AWS, Claude Models on Google Cloud (Anthropic managed), and Amazon Bedrock are each named separately.

The distinction decides her bucket. Claude Platform accepts Amazon S3 or Google Cloud Storage, Claude Platform on AWS accepts Amazon S3, and Claude Models on Google Cloud (Anthropic managed) accepts Google Cloud Storage. Because her app runs on Claude Platform on AWS, she creates an Amazon S3 bucket.